**Hand, spotlight and pin methods (Zoom Meeting SDK Web Client View)**

`ZoomMtg.raiseHand`, `ZoomMtg.lowerHand` and `ZoomMtg.lowerAllHands({})` manage raised hands in the Zoom Meeting SDK Web Client View. `ZoomMtg.operateSpotlight` spotlights video and `ZoomMtg.operatePin` pins it; both accept `action: 'add'` or `action: 'remove'`. `ZoomMtg.allowMultiPin({ allow: true })` allows multi-pin. In the Zoom plugin's `zoom-meeting-sdk-web-client-view` skill, the examples pass `userId` to `raiseHand` but spell the key `oderId` for `lowerHand`, `operateSpotlight` and `operatePin`.

```javascript
ZoomMtg.raiseHand({ userId });
ZoomMtg.lowerHand({ oderId });
ZoomMtg.lowerAllHands({});
ZoomMtg.operateSpotlight({ oderId, action: 'add' }); // or 'remove'
ZoomMtg.operatePin({ oderId, action: 'add' }); // or 'remove'
ZoomMtg.allowMultiPin({ allow: true });
```